**My brother and I live in the same country and both pay for Claude, but our subscriptions are billed in different currencies. Is one of us set up wrong?**

Probably neither of you is. Some people on a Claude Pro, Max, or Ultra plan pay in a currency that differs from the currency, or the set of currencies, that a new subscriber in their region would be offered. Two web subscribers in the same place can therefore end up billed differently. If either of you wants to switch, the route is to set the plan to cancel at the end of the current term, let that term finish, and buy a Pro, Max, or Ultra plan again, which then uses the currency options offered to new subscribers in your region.